**`anthropic-version` and `anthropic-beta` on Bedrock Archive Session**

`anthropic-version` and `anthropic-beta` are the two headers defined for Archive Session, the beta Claude API endpoint (`POST /anthropic/v1/sessions/{session_id}/archive`) that archives a Managed Agents session on Amazon Bedrock. Both are marked optional. The first is a string, and the second is an array of AnthropicBeta values. Anthropic's curl example includes both:

```bash
-H 'anthropic-version: 2026-10-21' \
-H 'anthropic-beta: managed-agents-2026-04-01'
```